After moving a meeting recorder onto an older build server, a DevOps contractor finds that the app dies with a segmentation fault. The recorder uses the Zoom RTMS SDK, the library for receiving Zoom meeting media streams.

The RTMS troubleshooting guide in the partner-built Zoom plugin of Anthropic's knowledge-work-plugins repository attributes this crash to a Node.js version below 20.3.0. Its remedy is to check the version, upgrade with nvm, and then reinstall the dependencies from a clean state:

```bash
# Check version
node --version

# Upgrade with nvm
nvm install 24
nvm use 24

# Clear cache and reinstall
npm cache clean --force
rm -rf node_modules package-lock.json
npm install
```

If `node --version` prints anything under 20.3.0, she has found the likely cause. The upgrade is only part of the fix, which also clears the npm cache and deletes `node_modules` and `package-lock.json` before `npm install` runs again.